Five cents versus $0.625 (USD) is the cost gap for 100,000 cached tokens when a request refused by Claude Opus 5.5 is retried on Claude Opus 4.8, assuming the refused request read those tokens from cache and both models count them equally. The higher figure uses Claude Opus 4.8's 5-minute cache write price of $6.25 per million tokens. The $0.05 figure uses its cache read price of $0.50 per million, and it applies when the retry carries a token from fallback credit, a Claude Platform beta.